# How to keep a read-only memory store unchanged on disk

This procedure applies to Claude Managed Agents (beta) sessions that run in self-hosted sandboxes, where your own worker downloads each attached memory store into a directory under `/mnt/memory/`. The goal is to preserve both the store and the sandbox's copy of it.

**1. Attach the store as read-only.** List it in `resources` when you create the session, with `access: "read_only"`. From then on the worker uploads nothing from the store's directory, and the `write` and `edit` tools reject attempts to modify files in it.

**2. Find the remaining ways to write.** The read-only setting doesn't stop `bash`, nor custom tools or MCP servers that you serve from the sandbox. Their edits can't reach the store, but they do succeed against the local files.

**3. Remove those ways.** Disable the `bash` tool for the agent. Then review its custom tools and MCP servers, and give it none that write to the sandbox's filesystem. Both steps are needed, since either route alone can modify the copy.

**4. Leave the store's path empty.** A read-only volume mounted at the store's path looks like a stronger guard, but it breaks the session. Mounting puts a directory at that location, and the worker fails the work item whenever something already exists there. The worker creates each store's directory itself when it claims a session.

On hosts other than macOS, which has its own preparation steps, create only the parent directory and make it writable by the user the worker runs as:

```bash
sudo mkdir -p /mnt/memory && sudo chown "$USER" /mnt/memory
```